# Annotated preamble: what sits above an async tools loop

Before any looping starts, a Python program that uses async tools on the Claude Messages API fixes a client, two time limits and a tool list. Async tools let the application answer a slow call with a `"running"` result and supply the outcome later. They need no beta header of their own.

```python
import anthropic
from anthropic.types import ContentBlock, MessageParam, ToolResultBlockParam, ToolUnionParam

client = anthropic.Anthropic(max_retries=10)   # A
MAX_WAIT_SECONDS = 600                         # B
MAX_IDLE_SECONDS = 1800                        # C

tools: list[ToolUnionParam] = [                # D
    {
        "name": "run_tests",
        "description": "Run the test suite of one package. A run takes minutes.",
        "input_schema": {"type": "object", "properties": {"package": {"type": "string"}}, "required": ["package"]},
    },
    {"type": "wait_20261101", "name": "wait", "max_wait_seconds": MAX_WAIT_SECONDS},
]
messages: list[MessageParam] = [{"role": "user", "content": "Run the tests of the api package and tell me what failed."}]

response = client.messages.create(model="claude-opus-5-6", max_tokens=16000, tools=tools, messages=messages)  # E
```

**A.** Left alone, the Anthropic Python SDK makes 2 retries. That is too few here, because a brief API overload would terminate the loop with a tool call still in progress. Anthropic's example uses 10.

**B.** This caps one hold, meaning one stretch of leaving a `wait` call unanswered. It is passed as `max_wait_seconds`, which the API communicates to Claude. Applying the limit remains the application's job.

**C.** A separate clock covers the case where Claude ends its turn while work is running. Choose a value longer than your slowest tool needs.

**D.** The slow tool is an ordinary custom definition with `name`, `description` and `input_schema`, and nothing in it marks it as async. The wait tool is declared next to it with type `wait_20261101`.

**E.** The loop repeats this one call. The four imported types all come from `anthropic.types`.